**I always understood rate limits to be per endpoint. If our chats job and our projects job hit different Compliance API paths, with Admin API keys from different linked organizations, they can't starve each other, correct?**

They can. The Compliance API allows 600 requests per minute for each parent organization, and that is a single budget. Every `/v1/compliance/*` endpoint draws on it, and so does every key under the parent: its Compliance Access Keys and the Admin API keys of all linked organizations.

If the chats job sends 450 requests in a 1-minute window, 150 remain for the projects job, whichever key or path it uses. Splitting traffic across keys or endpoints therefore adds no throughput. When an integration needs more than 600 per minute, ask your Anthropic representative for a higher limit.